Work on Todoist projects, as distinct from individual tasks, has its own group of tools when Claude is connected to Todoist. Going by the names, `add-projects` concerns adding projects, `find-projects` finding them and `update-projects` updating them. Collaborators appear in `find-project-collaborators`, and the group is rounded out by `project-management` and `project-move`. All six come with the Todoist plugin listed in the Claude marketplace.